**Q: I came across something called Website Auditor in the Claude marketplace. I'm new to plugins, so what is it actually for?**

Website Auditor is a plugin listed on the Claude marketplace that combines two jobs: AI visibility checks and site audits. AI visibility here means how a website shows up in AI assistants. The listing sums up the plugin in one line: "AI visibility + site audits: see if ChatGPT, Perplexity, Claude & Gemini recommend a website." You would use it to find out whether those four assistants recommend a given site, and to get a standard technical audit of that site from the same plugin. The listing page has an "Add to Claude" link.